An HTTP 200 doesn't prove that a Claude on-demand compaction request (beta header `compact-2026-09-04`) produced a summary. If the summarization call invoked a tool, returned no text or ended abnormally, `content` comes back empty and there is no `compaction` block to find. Such an attempt is billed anyway and appears in `usage.iterations`; the usage there is zero only if no call could be made. Keeping the existing history and compacting later is an option in every case. To tell the outcomes apart, read `stop_reason` before looking for the block: success reports `"compaction"`.